**Q: I'm new to the Claude API's beta Compliance Settings, and I came across an object called `BetaAccessTransparency`. Can I set its `type` to `"enabled"` to switch Access Transparency on?**

No. `BetaAccessTransparency` is read-only, so it reports a status and is not something you write to. Anthropic's reference for the Claude API's beta Compliance Settings describes it this way: "Whether Access Transparency is on. Read-only."

The object has one field, `type`, which holds one of two strings. When Access Transparency is on, the object looks like this:

```json
{ "type": "enabled" }
```

When Access Transparency is off, it looks like this:

```json
{ "type": "disabled" }
```

You can check that value to learn the current status, but it is not a way to change that status.